`apiKey`, `APIKey`, `.apiKey()`, `AwsClientOptions.ApiKey` and `Auth::ApiKey` are language-specific spellings of the `api_key` option, which supplies an API key when a Claude Platform on AWS SDK client is created. TypeScript and PHP share `apiKey`. Go uses `APIKey`, Java uses `.apiKey()`, C# uses `AwsClientOptions.ApiKey`, and Rust uses `Auth::ApiKey`. Python takes `api_key` itself:

```python
from anthropic import AnthropicAWS

client = AnthropicAWS(api_key="<key from the AWS Console>", aws_region="us-west-2")
```